A podcast network stores only session IDs for its cloud Claude work and fetches each transcript when an editor clicks a link. After producers tidied up old tasks and chats, many links began returning 404 Not Found.

Remote sessions in the Compliance API (the cloud sessions of a Claude Enterprise organization) are deleted together with the object they belong to:

- A cloud session that Claude started from a chat is deleted with the chat, including when the organization's custom conversation retention period deletes that chat.
- Sessions started by a scheduled task's runs are deleted with the task.
- In the new projects experience, a project's conversation and thread sessions are deleted when a user deletes the project.

The remote session endpoints stop returning a deleted session, and the Compliance API cannot recover its transcript. The fix is to store transcript content through a regular export, not just the IDs.